An integration test at an e-bike app company passes on some runs and fails on others. It asks the agent for a deploy, sends a second message during the deploy, and asserts that the reply always lands before the deploy's result.

Sending a message while a call is open is the right way to check async tools in Claude Managed Agents (beta), the setting that lets an agent respond while tool calls run. One possible order, with the in-between status events left out:

```text
agent.custom_tool_use      E1, deploy
user.message               "While that runs, draft the release note."
agent.message              the draft
user.custom_tool_result    E1
agent.message              the outcome of the deploy
session.status_idle        end_turn
```

The client sends both `user` events, and `E1` is the ID of the call's event. Other orders are also correct, so the assertion is the bug: neither test nor client should rely on the response preceding the result.